A site reliability engineer notices that traces from one Claude API workspace appear in two different monitoring backends. She assumed each workspace had a single export target and suspects a bug.

The Claude API's beta telemetry destinations work differently. A destination is an OTLP/HTTP endpoint that receives OpenTelemetry spans, and it belongs to the organization. Each destination covers some set of workspaces, and a workspace's spans go to every enabled destination that covers it. If two enabled destinations both cover her workspace, both receive its spans.

She can confirm this by calling Retrieve a Telemetry Destination, `GET /v1/organizations/telemetry_destinations/{destination_id}`, once for each `tdst_...` ID and comparing two fields. If both responses contain the following, the duplication is expected:

```json
{
  "state": {
    "type": "enabled"
  },
  "workspaces": {
    "type": "all"
  }
}
```